**Q: Is an approval that came from a vendor's link locked to that vendor? I'm assuming direct Claude API calls would need a second application.**

They don't. The Enterprise Frontier Safeguards (EFS, in beta) approval that your company gets by applying from a vendor's link also covers requests that you send to Anthropic yourself. The setup is separate, though. For requests through the vendor, the vendor connects your bucket and key and turns on EFS in its product. For your own requests, follow the Finish setup steps on the main Apply for Enterprise Frontier Safeguards page. EFS remains for your organization's internal use only, unless Anthropic approves your company to offer EFS to your customers.